**Suppose a bad migration mangles the profile IDs stored in our customer table. Would Claude calls on Bedrock or Vertex AI start failing and tip us off?**

Don't count on it. On Amazon Bedrock and Vertex AI, a successful response doesn't confirm that the user profile ID on the request matches a real profile, so an error-free run tells you nothing about whether those IDs are good. A user profile is the record that registers an end customer, and its `uprof_` ID comes back from `POST /v1/user_profiles` in a Claude API organization or one on Claude Platform on AWS. That returned value is the one your table should hold.

Bedrock can return a 400 when the ID goes to a model or endpoint that doesn't take it, but that is a different problem.